A game studio generates villagers' dialogue while the player stands in front of them, so quick replies matter. Its prototype called the Claude API with `speed: "fast"`, but the release build reaches Claude Fable 5.2 through Claude in Microsoft Foundry, and the developer has copied the request over unchanged.

Fast mode works differently on that platform. Foundry supports it for Claude Fable 5.2 on deployments hosted on Anthropic, and gives it a model ID of its own where other platforms use a request parameter. The studio makes two changes: it removes `speed: "fast"` from the request, and it sends the requests to a `claude-fable-5-2-fast` deployment.

If the prototype stays on the Claude API, it continues to use `claude-fable-5-2` with `speed: "fast"` in its Messages API requests.